# Worked example: writing a `data_residency` block

This example configures data residency on an `anthropic_beta_workspace`, a resource of the Anthropic Terraform provider. The `data_residency` block accepts three arguments, all optional: a List of String named `allowed_inference_geos`, and two Strings named `default_inference_geo` and `workspace_geo`. A geo is a geographic region value.

```terraform
resource "anthropic_beta_workspace" "example_beta_workspace" {
  name = "Workspace Name"
  data_residency = {
    workspace_geo          = "us"
    allowed_inference_geos = ["unrestricted"]
    default_inference_geo  = "us"
  }
}
```

**`workspace_geo = "us"`** chooses the geographic region where workspace data is stored. The value "us" is both the default and the only available value. It can be set only when the resource is created and is immutable afterward, so a later plan that changes it fails.

**`allowed_inference_geos = ["unrestricted"]`** permits inference in all geos. The API value is the string "unrestricted", but Terraform expresses it as a list with that one element. The argument can instead hold a list of specific geos. Omitting it also gives 'unrestricted'.

**`default_inference_geo = "us"`** is the geo applied to requests that omit the inference geo parameter. It accepts "global" or "us", and it would have been 'global' had the line been left out. The value must be a member of `allowed_inference_geos`, except when that argument is `"unrestricted"`, as it is here.

Deleting either inference line later does not restore its default. When `allowed_inference_geos` or `default_inference_geo` is removed from the configuration, the workspace keeps its current value, so this one would go on defaulting to "us".